An Owner at a farming cooperative selects **Revoke** on a leaked connect token for the Claude Enterprise MCP tunnel that serves the grain pricing tools, and the revoke fails. She isn't sure how long to keep clicking, or whether she should pause until existing traffic dies down once it works.

The limit is two failures. If the revoke fails twice, the team switches to the procedure for responding to a compromised MCP tunnel. If her second attempt succeeds, the leak response moves straight on to checking the tunnel's certificates and tokens. A revoked connect token can still have open connections, and the team doesn't wait for them to end before continuing. Each cluster or host that used the revoked connect token disconnects until the engineer deploys a new token to it.